After years as a network technician, Marcus wants to move into cloud work. He doesn't know whether to begin with a book, a recorded class or a scheduled session he can attend live, and he has little patience for browsing long lists.

The O'Reilly plugin from the Claude marketplace is meant for this kind of request. It connects Claude to O'Reilly's catalog of learning resources. Marcus tells Claude in his own words what he is looking for, such as "I want to learn cloud fundamentals, coming from networking." According to the plugin's listing, he then gets top recommendations for O'Reilly books, video courses, upcoming live events, curated learning plans, and more.

Since the recommendations span several formats, he can compare a book against a video course or a learning plan before he commits his evenings. He starts by choosing "Add to Claude" on the listing.